**Is there a cheap sanity-check call for the Claude Tag API? One request keeps returning a bare 404 and I can't tell what's missing.**

List your workspaces without a filter, reusing the failing request's key and headers. Because that call names no resource, its status isolates the cause in this beta API for Claude Enterprise organizations:

- **`200`:** Access works. An ID in the failing request's path, body or query wasn't found or isn't your organization's. An ID for a Slack Enterprise Grid workspace that isn't set up yet also produces `404`.
- **`404`:** The `anthropic-beta: experimental-claude-tag-2026-10-21` header is missing, or the API isn't enabled for your organization.
- **Anything else:** Resolve that error before going further.

If the failing request sets up a channel, check the Slack conditions for channel setup first.